**Sealed Safety Data storage** and **Safety Case and Transcript storage** are the two storage settings of an Enterprise Frontier Safeguards (EFS, beta) workspace on Claude Platform on AWS, and you select your bucket under each. The first sets the destination for Sealed Safety Data: prompts, responses, and model reasoning, encrypted in Anthropic's format. Your team can't read that data, even though it's in your bucket. The second sets where Anthropic delivers Transcripts and Safety Cases, which are sent for your team to read.